**Do custom limits apply to Claude Opus 5.6?**

An organization with custom limits for Claude Opus 5.5 on the Claude API will find that they cover Claude Opus 5.6 too, because the two models share their rate limits, custom ones included. Sharing doesn't mean a large workload should be flipped over all at once. Shift high-volume traffic in stages, since Claude Opus 5.6 is also subject to a constraint it doesn't share with Claude Opus 5.5: its own ramp limit.